**Auth keeps failing on my agent's MCP calls. The credential says `https://API.githubcopilot.com/mcp` and the agent says `https://api.githubcopilot.com/mcp/`. Are the capitals or the missing slash to blame?**

Neither. Claude Managed Agents (beta) matches the vault credential's `mcp_server_url` against the agent's `mcp_servers[].url`, and it normalizes both first: scheme and host are lowercased, and default ports and trailing slashes are stripped. Your two URLs match after that step, and an explicit default port on one of them wouldn't matter either.

Comparing those two fields is still the right check when a declared server fails to authenticate. Three differences prevent a match: a different path, a different subdomain, or a non-default port. Since yours match, confirm that the vault with this credential is in the session's `vault_ids`.